**Q: For Claude on Google Cloud, can't I just point `ant --base-url` at a Google address and carry on?**

`--base-url` is the global flag that overrides the API base URL in the `ant` CLI, but it isn't the one for this setup. Claude Models on Google Cloud (Anthropic managed) has a dedicated set of flags, used instead of both `--base-url` and `--workspace-id`:

- `--google-cloud-project`
- `--google-cloud-workspace-id`
- `--google-cloud-location`
- `--google-cloud-base-url`

So if you need a custom address on that platform, reach for `--google-cloud-base-url`, and give the workspace through `--google-cloud-workspace-id`. Keep plain `--base-url` for the case where you want `ant` to send Claude API requests to a different base URL outside that Google Cloud offering.